Two sets of per-token rates drive Anthropic's cost estimate for moderating content with Claude. The higher set, $5.00 per million input tokens (MTok) and $25.00 per million output tokens, is shared by Claude Opus 4.8 and Claude Opus 5. The lower set charges $0.10 per million input tokens and $0.50 per million output tokens, and it belongs to Claude Haiku 5.5.